**Q: HubSpot Starter is enough for canva-creator to schedule my social posts, isn't it?**

It isn't. According to the canva-creator skill in Anthropic's small-business plugin, staging social posts in HubSpot requires Marketing Hub Professional. On HubSpot Starter or Free, the skill has Claude skip Stage 5, the HubSpot staging step that closes the five-stage workflow, and export a CSV instead. The file that describes this is `reference/hubspot-staging.md`. Claude confirms your HubSpot tier during the pre-flight check that comes before Stage 1, so the question is settled before the posting calendar is built.